`get_current_weather` is a better Claude API tool name than `weather`, because it is specific. It states the action (get) and the exact thing returned (current conditions), while the shorter label only points at a subject. A tool here means a function that an application defines for Claude to call, and its name sits alongside a description and a JSON Schema for the inputs.

```json
{
  "name": "get_current_weather",
  "description": "Get current weather for a location",
  "input_schema": {
    "type": "object",
    "properties": {
      "location": {
        "type": "string",
        "description": "City and state, e.g., San Francisco, CA"
      }
    },
    "required": ["location"]
  }
}
```